**`parentSettingsBehavior` when an organization is removed from Claude Code's managed settings**

`parentSettingsBehavior` is a Claude Code managed setting that needs a separate decision when an admin removes the organization from the managed settings kept beside the Enterprise Admin Console. Leave it as it is on any computer, SSH host, or WSL distribution where another managed setting remains and Claude Desktop runs sessions on the organization's provider. Without `"merge"`, Claude Code by default ignores the policy that Claude Desktop passes to its sessions, and that policy includes the sandbox for Code sessions. Everywhere else, remove `parentSettingsBehavior` if it was set for the console.